Wen leads a platform team and is drawing up a checklist of monitoring chores: charts, metrics, logs, alarms, outages and the duty rota. She wants to know how much of that list one Claude Code add-on can reach before she asks the team to try it.

The Grafana (self-hosted) plugin for Claude Code covers nine major tool categories: Dashboards, Datasources, Prometheus, Loki, Alerting, Incidents, OnCall, Navigation and Annotations. Wen can match them to her list. Charts fall under Dashboards, metrics under Prometheus, logs under Loki, alarms under Alerting, outages under Incidents and the rota under OnCall. Datasources, Navigation and Annotations are the three remaining categories. The tools come from the official Grafana MCP server, which the plugin runs locally in Docker.